Before a small training company installs anything new on its office PC, the IT technician wants to know what will actually be added. A colleague has asked for a way to have an AI agent shrink the team's recorded lessons, and the technician needs to see the parts involved.

For VideoRecompress Studio, a plugin in the Claude marketplace for Windows PCs, the listing names two included components. The first, Videorecompress Studio, runs on the user's computer. The second, contenta-video, compresses and re-encodes video files, and it does so through the VideoRecompress Studio CLI, a command-line interface whose command is:

```
videorecompress
```

So the technician can note one piece that runs on the office machine and one piece, contenta-video, that carries out compression and re-encoding by way of `videorecompress`.